**Q: Every Friday I assemble the same engineering update from the same three places. What would I actually type to have Claude Cowork draft it?**

Point Claude Cowork at a template file and at each place the content lives. Anthropic's Claude Cowork product guide gives this example for an engineering manager whose update draws on an Asana board, a metrics CSV and a Slack blockers channel:

```
Draft this week's eng update in the format of ~/Reports/weekly-template.md. Pull shipped items from my Asana "Done this week" section, key metrics from the CSV at ~/Reports/metrics.csv, and blockers from the #eng-blockers Slack channel since Monday. Save as weekly-update-2026-04-10.md.
```

According to the guide, you get back a filled-in draft that matches your template's structure and is grounded in real files and real messages.